**About $30-50 a day for 1,000 cobrowse minutes**

Roughly $30-50 per day, depending on the plan, is one estimate of the cost of 1,000 daily minutes of co-browsing between support agents and customers. The 1,000 minutes come from multiplying 100 sessions a day by a 10-minute average. The range is approximate, and it appears as the estimated cost for Zoom Cobrowse in the customer support co-browsing guide of the partner-built Zoom plugin.